# Review Checklist for a Claude Cookbook Draft

A reviewer reading a notebook for anthropics/claude-cookbooks can check it against `.claude/skills/cookbook-audit/style_guide.md`, the style guide of the cookbook-audit skill. The questions below cover several of its points.

**Are the four parts present?** The guide organizes a notebook as Introduction, Prerequisites & Setup, Core Cookbook Sections and Conclusion.

**Does the introduction follow the expected order and length?** The guide's structure is a hook that states the problem in 1-2 sentences, then 1-2 sentences on why it matters, then 2-4 bullet points of learning objectives describing what the reader will be able to do. One more sentence on broader applications is optional, so its absence is not a fault.

**Is the model name a constant?** The guide defines it once in setup, on the grounds that a constant model name is easier to change. Its good example reads:

```python
MODEL = "claude-haiku-4-5"
```

The setup template does the same with `MODEL = "claude-sonnet-5-5"`.

**Is each code block framed by prose?** A reader should be told what a block will do before meeting it, and told what was learned once it has run.

**Are visuals placed inline where possible?** The guide welcomes visuals as a way to break up long content and favors inline images over linking out to external content.

**Does the structure of the core use a permitted approach?** An architecture overview, a complete project, or a build toward a larger project are all approaches the guide says an author may wish to include.